`zoom-rest-api` and `zoom-mcp` are the two routing modes offered by the AI Companion Integration guide in the partner-built Zoom plugin for Claude. The guide recommends `zoom-rest-api` when a project needs deterministic backend jobs, strict retry behavior and explicit endpoint control. It recommends `zoom-mcp` when an AI system has to discover and invoke Zoom tools dynamically. An architecture that requires stable API automation plus AI-driven retrieval and assistance should use both.